How far a management credential reaches depends on the Claude organization it serves. Where the reach is set by scopes, so that the key works through the APIs those scopes cover, the organization is Claude Enterprise and the credential is an Enterprise Admin API key. Where the key manages the entire organization and nobody but an admin creates it, the organization is Claude Console and the credential is a Console Admin API key.